**I'm new to the Code Modernization plugin and a bit nervous. If I click "put in prompt" in the live pane, does it kick off the next step right away?**

It doesn't. The live progress pane in the Code Modernization plugin for Claude Code, an early-access display drawn beside the transcript, never runs a command by itself. The pane shows the upcoming step under a heading called **Next**, and the **put in prompt** button copies that command into the prompt box and stops there. Nothing executes until a person presses Enter, so the decision to start each step of a modernization stays with you.